**Architecture decision record: one schema set for several clouds and two model generations**

*Context.* Our catalog service gets schema-conforming JSON from Claude through structured outputs. It runs on Claude Fable 5.2 today, and we may add another cloud or a later model.

*Platform finding.* Structured outputs is stable on seven platforms: Microsoft Foundry, Amazon Bedrock, Amazon Bedrock (bedrock-runtime), Claude Platform on AWS, Claude Models on Google Cloud (Google managed), Claude Models on Google Cloud (Anthropic managed), and the Claude API.

*Model finding.* A separate set of earlier-model rules covers Claude Mythos Preview and every model numbered 5.5 or lower. Claude Fable 5.2 and Claude Haiku 5.5 both fall in that group. The general JSON Schema limitations of structured outputs still hold for them, with differences in three areas: nonstandard keywords, enum capitalization, and references to the root schema.

*Decision 1: standard keywords only.* Claude Fable 5.2 accepts most keywords that aren't part of JSON Schema, including OpenAPI's `nullable`, but later models return an error for them. Our schemas allow empty values with `"type": ["string", "null"]` instead.

*Decision 2: one adapter owns generation differences.* Responses from Claude 5.5 and earlier differ from later models in four ways, and the adapter documents each:

1. The stop reason `schema_enforcement_failed` is never returned.
2. An enum value can come back with different capitalization than the schema has.
3. An optional property listed ahead of a required one can be skipped, even when the input has a value for it.
4. Structured outputs stream in smaller pieces.

*Consequences.* Our schema files contain no nonstandard keywords, and the adapter is the first code we review when the model version changes.